An application built on Amazon Bedrock's Converse API has to switch to InvokeModel for any request that asks Claude for a `compaction` summary block. Of the two APIs on the `bedrock-runtime` endpoint, InvokeModel is the one that offers this capability. The chosen Claude model also has to be among those supported for it there. The feature, currently a beta on Bedrock, is called compaction on demand.